**Code review: latency changes to a Claude API agent that runs through an SDK tool runner**

The change under review adds three things to a multi-turn agent: a router that picks a model per turn, a top-level effort change once the task gets simpler, and hedged requests, which send the same call twice. The description says that message threads are irrelevant because the code never sets `thread`.

**Comment 1: that assumption needs evidence.** A message thread lets each call after a conversation's first send only its new messages. An SDK helper or tool runner can add the `thread` field without the application writing it. Please capture a request as sent and check it. The remaining comments apply if a thread is on.

**Comment 2: the router and the effort change.** A thread holds part of the request fixed, so anything that alters a setting partway through a conversation clashes with it. Switching models is one such case and a top-level change of effort is another. A top-level thinking change, or an edit to `system` or `tools`, would belong to the same group. Each should be checked against the field rules in the Message Threads documentation.

**Comment 3: hedging.** Sending one call twice also clashes with a thread. That covers the new hedged requests, and it covers client retries as well, so the existing retry logic belongs in the same check.

**Comment 4: a clean test run proves little here.** When a follow-up call on a thread can't go on, the entire conversation is resent, at a slower pace than an unthreaded call would have had. The SDK helper may do this, or abandon the thread, while the application sees no error.